**Supported image media types in the Claude Messages API**

`image/jpeg`, `image/png`, `image/gif`, and `image/webp` are the media types that the Claude Messages API supports for images. A media type is the label that identifies an image's format. When an image is sent with the `base64` source type, the label goes in the `media_type` field of the image block's `source` object, for example `"media_type": "image/jpeg"` for a JPEG.